How long is long enough to pause? A developer at a chain of language schools faced that question at term's end, when a script removing class projects from claude.ai began receiving 429 responses.

The response holds the answer. The script calls Delete project in the Compliance API, a Claude Enterprise feature that needs the `delete:compliance_user_data` scope, on projects in the new projects experience. If a 429 has no `x-should-retry: false` header, its `retry-after` value is the fewest seconds to wait before repeating the call. If 429s continue, the script backs off. This Python helper treats the value as a floor:

```python
def wait_seconds(headers, repeats):
    floor = float(headers["retry-after"])
    return floor * (2 ** repeats)  # repeats is 0 on the first 429
```

The doubling is this script's own choice. A 429 that does carry `x-should-retry: false` is not repeated at all.